**Questions and answers: pairing web search with the advisor tool**

These answers cover two tool definitions in the Claude API's beta Messages endpoint, `POST /v1/messages`: `web_search_20260318` and `advisor_20260301`.

*What identifies each tool?*
Search uses `type: "web_search_20260318"` with `name: "web_search"`. The advisor uses `type: "advisor_20260301"` with `name: "advisor"`, and it additionally requires a `model`.

*Which optional fields do they have in common?*
Five: `allowed_callers`, `cache_control`, `defer_loading`, `max_uses` and `strict`.

*Which are particular to one of the two?*
Search adds `allowed_domains`, `blocked_domains`, `response_inclusion` and `user_location`. The advisor adds `caching` and `max_tokens`. A domain list on the advisor, or a `max_tokens` on the search tool, is not part of that tool's definition.

*What can go in `allowed_callers`?*
It is an optional array, and the permitted entries are the same on the web search, web fetch and advisor tools: `"direct"`, `"code_execution_20250825"`, `"code_execution_20260120"` and `"code_execution_20260521"`. Below, `MODEL_ID` stands in for a real model ID:

```json
[
  {"type": "web_search_20260318", "name": "web_search",
   "allowed_callers": ["direct"]},
  {"type": "advisor_20260301", "name": "advisor", "model": "MODEL_ID",
   "allowed_callers": ["direct"], "max_tokens": 1024}
]
```

*How is cut-off advice recognized?*
If the advisor reaches its `max_tokens` cap, the `advisor_result` block has `stop_reason='max_tokens'`, and so does an `advisor_redacted_result` block. The worker model, meaning the model that sees the advice, gets a signal as well: a truncation note is added to the end of the advice text. In redacted mode that note sits within the encrypted blob.